`BetaManagedAgentsSendBedrockSessionEvents` is the object returned by the Send Events endpoint for Claude Managed Agents sessions on Amazon Bedrock, a beta API called with POST `/anthropic/v1/sessions/{session_id}/events`. Its `data` field is an array of `BetaManagedAgentsBedrockInputEvent` objects, and these are the events that were successfully sent to the session. In a session that has an `s3_mount` or `s3_object` resource, the request still succeeds when the session's sandbox does not start, so receiving this object does not confirm that the sandbox is running.